Checking room availability at one particular Accor hotel starts with the hotel's name. A traveller with a specific property in mind can name it, instead of describing a type of stay, and see which of its rooms are open on the dates of the trip. This is one of the uses that the Claude marketplace listing describes for the ALL Accor plugin for Claude.